**`s3_copy_error`**

`s3_copy_error` is the `type` of `BetaManagedAgentsS3CopyErrorObject`, carried by a `session.error` event in the beta Managed Agents API on Amazon Bedrock. It reports that a copy failed and that no more specific error type describes the cause. One such cause is an object that is over the `s3_object` size limits. As long as the sandbox has not started successfully, no tool runs in it.